Before an Owner revokes your install's certificate authority (CA) on a Claude Enterprise MCP tunnel it was wrongly tied to, find out whether another install there shares it. Collect a fingerprint from your corrected install and from each install of the wrong tunnel, running or stopped, addressing every one by its own install name. A match from another install means the CA stays. This check, valid for research preview tunnels from release 3.0.0, is the CA fingerprint comparison.